An organization that wants to see what Claude has done in its Atlassian apps can look in its audit log, because every tool call is recorded there. The rights under which those actions ran are the user's own existing Atlassian permissions. Both properties belong to Atlassian's Rovo MCP Server, the server listed in the Claude marketplace as the Atlassian connector.